The heatmap that Claude produced from Jonas's gene expression data looks convincing, but he is preparing a manuscript and expects a reviewer to ask how the numbers were computed. At the moment he could not answer, and he is unsure whether the statistics suit his kind of data.

Jonas can ask Claude to show its computational methods. In the same conversation, he types one of two requests:

- "show me the code"
- "explain your analytical approach"

Either request lets him verify that Claude is using appropriate statistical methods for his data type. The check builds his confidence in the results, and it helps him explain the analysis to reviewers when they ask about it.